**Tracing forty turns through five compaction schemes**

Take a conversation with Claude Fable 5.2 that has reached turn 40. Under preserved thinking, each `thinking` block's `signature` records everything that preceded it, and a replayed block must match that record.

*Keep-tail.* The client summarizes turns 1–34 and resends 35–40 verbatim. The thinking in 35–40 was produced with the full history present, so those kept turns fail the check.

*Background.* The client starts summarizing turns 1–34 off the critical path while the conversation continues, then swaps the summary in later. Every turn produced above the swap point fails in the same way. Without the `compact-2026-09-04` beta, neither this scheme nor keep-tail has an append-only client-side form.

*Simple.* The client sends the summary and turn 41, with nothing older replayed. No stale thinking remains to fail.

*Server-side.* Server-side compaction or context editing, where the product can use them, also replaces the failing schemes. The check compares the conversation as the client sent it.

*On-demand.* The `compact-2026-09-04` beta supplies the missing append-only form. It earns its place by measurement like any other scheme: the before number is the eval run of the unchanged harness with `drop_block`, set in the eval runner's configuration and never in production code.

A team may also leave keep-tail or background compaction in place and give up the retained turns' reasoning. One route strips their thinking deterministically and records the strip; the other sends `drop_block`, the field value that discards mismatched blocks. The same reasoning is lost either way. A rewrite is therefore not a given: measure what the kept scheme costs and write the decision down.